Evan Magnussen of Garner Health configured Claude Code's auto mode, where a classifier screens an agent's actions instead of the user approving each one, so that it does not approve messages to other people. His reason: "I personally don't like Claude to just act on my behalf when I'm communicating with another person." Anthropic's August 7, 2026 article "Running auto mode in production" noted that this adjustment mirrors that of Kai Zhou at Nuro, who switches back to interactive mode for work that touches other teams.